# Design note: an internal tool for managing plugin marketplace defaults

**Scope.** The tool calls the Update Plugin Marketplace endpoint of the Claude Plugins API to set the default installation setting on the organization's own marketplaces. It targets a Claude Enterprise organization, the only kind the Plugins API supports. Claude Platform (Claude Console) organizations and those with HIPAA readiness enabled are excluded.

**One call per marketplace.** A marketplace default becomes the organization-wide setting of each Plugin in that marketplace that has none of its own. Plugins added later are covered in the same way, so the tool does not need to run again whenever a marketplace grows. Its confirmation screen should state that the change reaches current and future Plugins alike, apart from those with individual settings.

**Throttling.** The limit is 60 requests per minute, counted per organization. It is not reserved for this endpoint: all Plugins API requests that create, change or delete something share it. The tool therefore sends its updates through one queue with a configurable rate, so that other automation keeps part of the allowance.

**What to record on success.** A 200 response is a `PluginMarketplace` object. Its fields include `id`, `name`, `created_at`, `default_installation_preference`, `owner`, `source`, `sync_status`, `last_sync_ended_at`, `last_sync_read_sha` and `type`. A sample response has `type` set to `"plugin_marketplace"`, an `owner` of type `"organization"`, `source` as `"directory"` and `sync_status` as `"success"`. The tool logs `id`, `name` and the returned default.

**What to record on failure.** Besides the general HTTP errors common to every method, the endpoint can return status 403 with the code `sandbox_egress_restricted`, located at `error.details.error_code` in the body. Targeting a member's personal marketplace also gives a 403, so the tool logs the error code next to the status.